**Sorting out which secret goes with which call**

A developer of a concert program-notes writer has three credentials on hand and keeps pasting the wrong one while making orchestras pay for their own usage.

Anthropic's sample code for Linked billing (beta on the Claude API) matches the credential to the type of call:

| Call | Credential |
| --- | --- |
| SDK or CLI | Federation settings of the operator service account (the back end's own identity), in environment variables, with the federation JWT's file in `ANTHROPIC_IDENTITY_TOKEN_FILE` |
| cURL to the Claude API | The service account's access token, in `ANTHROPIC_AUTH_TOKEN` |
| `auth.claude.com` | A client assertion JWT from the identity provider, in the file named by `CLIENT_ASSERTION_FILE` or replacing `YOUR_CLIENT_ASSERTION_JWT` |

Every sample also needs the app's client ID and redirect URI, found on the app's page in the Claude Console. Where SDK or CLI code runs, unset `ANTHROPIC_AUTH_TOKEN` and `ANTHROPIC_API_KEY`.